**First time using tools with the Anthropic Python SDK. What's a small setup for watching Claude reason between calls?**

One tool is enough to see interleaved thinking, which is reasoning between tool calls. Create the client, define `get_record` with a required string property `id`, and pass it in `tools`:

```python
client = anthropic.Anthropic()

response = client.messages.create(
    model="claude-opus-5-6",
    max_tokens=16000,
    thinking={"type": "adaptive", "display": "summarized"},
    tools=[
        {
            "name": "get_record",
            "description": "Get a product or supplier record by ID.",
            "input_schema": {
                "type": "object",
                "properties": {"id": {"type": "string"}},
                "required": ["id"],
            },
        }
    ],
    messages=[
        {
            "role": "user",
            "content": "Will product MUG-7 sell out before a reorder lands?",
        },
    ],
)
```

This first Messages API request only asks the question. The interleaved part can appear once you return a tool result, when Claude Opus 5.6 may start its response by thinking about it. Send each response back whole, thinking blocks included.